**How does Apollo sequence-load enrich leads? Tool, batch size, fields?**

Enrichment, the step that fills in details for leads you have approved, uses `mcp__claude_ai_Apollo_MCP__apollo_people_bulk_match`. The `sequence-load` skill in the Apollo plugin for Claude Code and Cowork sends people in batches of up to 10 per call, so loading 20 leads takes at least two calls. For each person it passes `first_name`, `last_name` and `domain`, and it sets `reveal_personal_emails` to `true`. The enriched results are then used to create the Apollo contacts that go into the outreach sequence.